**Q: Doesn't every Claude API key already determine its workspace? I found `anthropic-workspace-id` in our Python client setup and wanted to delete it.**

Check the key first. A key may not be scoped to one workspace, and in that case the header is how the Anthropic Python SDK client is told which workspace to use. It is supplied through the `default_headers` argument at construction:

```python
import anthropic

client = anthropic.Anthropic(default_headers={"anthropic-workspace-id": "wrkspc_..."})
```

The header name is `anthropic-workspace-id`, and the value is the workspace ID, shown here as the placeholder `wrkspc_...`. If the key that this code runs with isn't scoped to a single workspace, leave the line in place.